A coffee roastery's wholesale chat rebuilds its history before every new question. After a turn in which Claude read an importer's web page and called the roastery's `batch_log` function, the developer considers merging Claude's two replies into one entry, since the page request is in one and the page content in the other.

No merging is needed. On the Claude API, a turn that mixes a server tool (`web_fetch`, run by Anthropic) with a client tool accumulates in `messages` like any other tool-use exchange, whole and in order. In the Anthropic Python SDK, with `response` as the first reply and `continuation` as the second:

```python
messages = [
    *messages,
    {"role": "assistant", "content": response.content},
    {"role": "user", "content": tool_results},
    {"role": "assistant", "content": continuation.content},
]
```

The first `assistant` entry holds the `server_tool_use` and `tool_use` blocks, the `user` entry holds the `tool_result` blocks, and the last entry begins with the fetch result.